**Should I change the request body after `authorization_check_unavailable`?**

*Admin API, customer-owned storage, 503. Not sure whether my payload is at fault.*

Leave it as it is. In Enterprise Frontier Safeguards (beta), this 503 says Anthropic's approval for customer-owned storage couldn't be checked at that moment. The response includes a `Retry-After` header holding a number of seconds. Wait that long, then send the identical request.

Put the same handling on three calls: register, activate and attach. Each can return `authorization_check_unavailable`, and each can return the related 400 code `grant_required`. The wording differs by step. Registering and activating a bucket involve no workspace, so at those steps the message concerns your organization's approval rather than a workspace's.